The rule-workspaces endpoints of the Claude Admin API manage where a Workload Identity Federation (WIF) federation rule can mint tokens. A federation rule (`fdrl_...`) binds an issuer to a service account. `GET` and `POST` go to `/v1/organizations/federation_rules/{rule_id}/workspaces`, while `DELETE` goes to `/v1/organizations/federation_rules/{rule_id}/workspaces/{workspace_id}` for a specific workspace. The list is not paginated, so one `GET` returns every workspace attached to the rule.